**Q: What does a prompt cache read cost on Claude Fable 5.1, and should that number affect where I set my compaction threshold?**

Cache reads on Claude Fable 5.1 are $0.25 USD per million tokens, which is 2.5 percent of that model's input price. The figure is specific to Claude Fable 5.1; cache read pricing differs from model to model, so don't reuse it elsewhere.

It should affect your threshold. Compaction means condensing a long conversation into a shorter one, and teams often trigger it early to cut spending. With cached history this cheap to read, compacting early can be the wrong trade-off between cost and intelligence. Run experiments with later compaction points before settling on one.